Auto is one of the permission modes for a Claude Code cloud session. In Auto, a classifier reviews Claude's actions instead of asking you about them. The mode appears in the list unless your organization turns off auto mode. On claude.ai/code it can show up grayed out; the fix in that case is to select a model that supports auto mode.